An intranet administrator is building a single search box for staff. Typing a word should return matching documents, team areas and colleagues from Confluence together. The confluence plugin in Anthropic's claude-tag-plugins repository documents a v1 endpoint that covers all three: `GET /rest/api/search` searches content, spaces and users.

It takes `cql` (a Confluence Query Language query), `limit`, `start`, `includeArchivedSpaces` and `excerpt`, whose values are `highlight`, `indexed` or `none`. Results are typed, so his code checks where each one's data sits:

```
.results[].content
.results[].space
.results[].user
```

For a separate people picker, he can call `GET /rest/api/search/user`, which searches users only and takes `cql`, `limit` and `start`. A query for names like Jane uses `~`, the contains or fuzzy operator:

```
user.fullname ~ "jane"
```